A logistics company retired the route-planning assistant that let Claude reach its internal servers. The platform engineer assumed that once people stopped using it, the private connection was effectively gone. Months later, she noticed its pods still running on the cluster.

That is expected behavior for an MCP tunnel in Claude Enterprise. Until someone removes the tunnel, its tunnel stack, the software deployed on the cluster or host, keeps running. The tunnel's tokens and its certificate authority (CA) also stay on that cluster or host.

Her fix is the tunnel removal procedure: remove the connectors, stop the stack, archive the tunnel, and delete the stored credentials. Before she begins, she confirms with the team that nobody needs the tunnel anymore, because removal of a Claude Enterprise MCP tunnel is permanent.